How long can a team keep production traffic on a legacy Sonnet model before retirement becomes possible? For the Sonnet model released on February 17, 2026, Anthropic states that it will not be retired any earlier than February 17, 2027. The model in question is Claude Sonnet 4.6, whose Claude API ID is `claude-sonnet-4-6` and whose lifecycle status reads "Active (legacy)".